A tutoring startup's only developer has embedded video lessons in its app, and sessions keep failing in ways she cannot explain. She wants a record of what the software did, both for her own debugging and to send to Zoom. What she needs are Zoom SDK logs, which help diagnose issues during development and back up Zoom support escalations. The Zoom plugin (`partner-built/zoom-plugin` in Anthropic's knowledge-work-plugins GitHub repository) covers collecting them in its general skill, in a reference titled "SDK Logs & Troubleshooting". That reference says to always consult Zoom's official log retrieval guides for the most up-to-date instructions:

- Video SDK: https://developers.zoom.us/blog/vsdk-log-retrieval-instructions/
- Meeting SDK: https://developers.zoom.us/blog/msdk-log-retrieval-instructions/

If either address is unavailable, the reference says to search for "zoom sdk log retrieval" to find the current documentation.